Katana Cloud Inventory, inventory management software for product businesses, lists "Set up fast" as a key feature on its Claude marketplace page. According to that listing, using Katana in Claude lets a business build its products, variants and BOMs (bills of materials) from material it already has. Three inputs are named: the business's website, a supplier price list, or engineering drawings.